**Q: I set `scope` on our GitHub entry in Claude Desktop on 3P to trim permissions, but we authenticate through a GitHub App and nothing changed. I assumed scope always applied. Did I format it wrong?**

Formatting is probably not the cause. In a GitHub entry of `managedMcpServers`, `scope` is ignored for GitHub Apps, because a GitHub App's registration sets its scopes. To change what the app may do, change its registration.

The field matters when your `clientId` belongs to a GitHub OAuth app. There, `scope` is a list of GitHub OAuth scopes separated by spaces, and when you leave it unset, Claude Desktop's default scopes apply. The field also needs a `clientId`, so it is not available when people connect through their GitHub CLI (`gh`) sign-in.